**Planning a setup where one agent hands work to a specialist agent that has its own MCP server. Whose servers count for the network rules?**

Both agents' servers count. With `limited` networking in Claude Managed Agents (beta), the MCP host check extends to any agent that the session's agent can delegate to. While `allow_mcp_servers` stays at its default of `false`, the specialist's MCP server host has to appear in the environment's `allowed_hosts`. If it doesn't, session creation fails with a 400 error, just as it would for a server declared on the main agent. Before starting sessions, either gather the hosts from every agent involved into `allowed_hosts`, or set `allow_mcp_servers` to `true`.